A solutions architect named Tomás must explain to his team how live meeting data will travel from Zoom to their server, and he assumes a single socket carries everything. The zoom-rtms skill in the partner-built Zoom plugin (anthropics/knowledge-work-plugins) says otherwise. According to the skill, Zoom Realtime Media Streams (RTMS) uses a two-phase WebSocket architecture with two separate connections. The Signaling connection handles authentication, control and heartbeats. The Media connection carries the actual audio, video and transcript data.

The skill gives the lifecycle as Webhook -> Signaling -> Media -> Streaming. Tomás can describe it in that order: the backend waits for an RTMS start webhook event, the Signaling connection comes next, the Media connection follows, and then streaming runs. The skill's guides `concepts/connection-architecture.md` and `concepts/lifecycle-flow.md` cover the two-connection design and the flow.